**Self-hosted sandbox, memory store attached, session stuck waiting on "action". No tool call in the events. Where do I even look?**

Look at the worker host's logs. When a self-hosted Claude Managed Agents session goes idle with `stop_reason.type` of `requires_action`, and there is no pending `agent.tool_use` or `agent.mcp_tool_use` evaluated as `ask` and no `agent.custom_tool_use` to answer, the worker failed the work item it claimed. The typical cause is a memory-store mount error, which is logged only on that host.

Your client shouldn't `continue` forever in this state. Surface the failure, fix the host, then re-queue the work with an interrupt (TypeScript, beta namespace):

```ts
await client.beta.sessions.events.send(session.id, {
  events: [{ type: 'user.interrupt' }],
})
```